**Q: I've administered plenty of enterprise tools, and I assumed the admin dashboard is the only place to see Claude Cowork usage. Correct?**

The admin dashboard is one option, but it is not the only one. For Claude Cowork enterprise deployments, usage analytics are available both in the admin dashboard and in the Analytics API. Anthropic also lists expanded OpenTelemetry support as part of monitoring. On the control side, admins have granular connector permissions. Anthropic groups these items under monitoring and admin controls in its on-demand webinar "Deploying Claude Cowork across the Enterprise — with PayPal," a session for the people who own an organization-wide rollout of Claude Cowork.